`user.define_outcome` events return a `400` error in self-hosted Claude Managed Agents releases after 0.16.0, because outcomes aren't available there. Send the task in a `user.message` event instead. Outcomes that are still open should be allowed to finish before you upgrade from 0.16.0 or earlier; otherwise they get no verdict.